An analyst at an investment firm had seen Claude produce a polished financial document directly in its interface. His manager asked whether the team's own Python scripts could generate that kind of file, or whether the ability existed only in the interface.

Their scripts can use the same Skills. The Claude Cookbook notebook "Claude Skills for financial applications" (published October 15, 2025) states that the Excel, PowerPoint and PDF Skills it calls through the API are the ones that power Claude Creates Files, the feature that lets Claude create professional financial documents directly in the interface. From code, the notebook reaches them with the Anthropic Python SDK's `client.beta.messages.create`, which is a beta call. It lists each skill in the `container` parameter, for example `{"type": "anthropic", "skill_id": "xlsx", "version": "latest"}` for Excel, and includes the code execution tool in the request.